**The Remote Control setting for Claude Science**

**Remote Control**, an Owner setting in **Organization settings > Claude Science** on Team and Enterprise plans, lets members connect a server or cluster with remote control. Combined with **Members' computers**, it also lets them run code directly on their own computer where supported, with less protection for their files. It is off by default, and changing it changes the setting in Claude Code too. While it's off, members may see **Request access** at claude.ai/science, and Owners review those requests on the **Requests** tab in **Organization settings**.